File names like `$OUTPUT_DIR/lesson_plan.docx`, `student_materials.docx`, `observation_template.docx` and `source_packet.docx` come from the `id` of each entry in the `documents[]` array of `lesson.json`. Every entry yields exactly one editable Word file, and `.html` and `lesson.json` working files appear alongside them. What generates this output is `scripts/render_all.sh`, which the `k12-lesson-plan-creation` skill (GitHub repository anthropics/k12-teacher-skills) runs like this:

```bash
bash scripts/render_all.sh lesson.json "$OUTPUT_DIR"
```